**Hook types supported by `SessionStart` in Claude Code**

`SessionStart`, the Claude Code hook event that runs when a session starts or resumes, accepts only two handler types: `type: "command"` and `type: "mcp_tool"`. Claude Code hooks in general can be shell commands, HTTP endpoints, MCP tool calls, LLM prompts, or subagents, but for this event the choice narrows to a shell command or an MCP tool call.